NumberSchema is the Model Context Protocol (MCP) elicitation schema for numeric input, used when a tool requests a number from the user on demand. In SEP-1034 (created 2025-07-22, Final), its `type` is either `"number"` or `"integer"`, and it gained an optional numeric `default` alongside its other optional fields. The TypeScript definition reads:

```typescript
export interface NumberSchema {
  type: "number" | "integer";
  title?: string;
  description?: string;
  minimum?: number;
  maximum?: number;
  default?: number; // NEW
}
```

SEP-1034 preserves the accepted design only, so the current MCP specification takes precedence.